Yusuf is a backend developer on Claude Max. He spent the morning refactoring a service in his terminal with Claude Code, then opened Claude in the browser to draft release notes and found he was close to his limit. He had assumed the terminal and the chat had separate allowances.

They share one. Combined usage across Claude conversations and Claude Code terminal usage counts toward his plan's limits. Usage credits, the pay-as-you-go option for Pro, Max, and Ultra plans, also cover both: once an included limit is fully used, they apply to his chats and to his Claude Code sessions, billed at standard API rates. Yusuf enables them in Settings > Usage and buys credits, and he can then keep refactoring and writing past the limit.